**Q: Our Reward team is looking at Ravio for Claude. I assumed its pay benchmarks come from salary surveys that employees fill in. Is that how it works?**

That isn't how Ravio describes it. According to Ravio's listing in the Claude marketplace, its compensation benchmarks are built from live employee records, and those records are synced directly from companies' own HR systems. Ravio also says that a transparent methodology stands behind every insight, and it presents the benchmarks as trusted data meant for People and Reward teams like yours. These are Ravio's own claims about its product. The Ravio MCP is the connector that brings this benchmark data into Claude, where it sits alongside your own pay and salary bands.